The author of an analytics server keeps revisiting how his tools format what they send back. He has opinions about how results should be structured and who they are meant for, and he wants to raise them with the Model Context Protocol (MCP) project.

Those questions fall under the MCP Core Primitives working group. Its focus is tool result shape, stability, and audience, and the work sits under the Improved Primitives area of the MCP roadmap. The leads are Kurtis Van Gent and David Soria Parra, and the Discord channel is `#core-primitives-wg`. Like every MCP working group, Core Primitives runs under a charter that sets its scope, leads, and operations, and it exists to deliver concrete outcomes such as SEPs, extensions, and code.